# Handover note: admin automation for a company with two Claude organizations

Our company has a Claude Enterprise (claude.ai) organization for staff and a Claude Console organization for API work. These are the November 5, 2026 betas that the admin scripts touch, sorted by which organization they belong to.

**Claude Enterprise: Security posture data in the Compliance API.** There are two separate reads. The current results come from one endpoint:

```
GET /v1/compliance/organizations/{organization_id}/security_posture
```

It was added to return an organization's current Security posture results, which makes it a snapshot. For changes, read the Compliance API Activity Feed, which began recording changes to attestations on the **Security posture** page in claude.ai **Organization settings**. Our report uses the endpoint for "what is the state now" and the feed for "what changed".

**Claude Enterprise: sign out everywhere.** The Admin API gained a way to sign a member out of Claude everywhere, and it needs a beta header. Do not treat it as offboarding. At release, the member stayed in the organization and could sign in again, and there were some things the request did not end.

**Claude Console: IP allowlist.** This is set up in the Claude Console. It accepted IPv4 addresses, IPv6 addresses, and CIDR ranges (blocks of addresses written as one entry), up to 1,000 per organization. Covered services refused requests from any address missing from the list, which limits where a leaked API key can be used. Before anyone moves a server to a new address, add that address, or its legitimate requests to covered services will be refused too.